**Q: Which TRES Finance reports handle period-end work, and where do I find mark-to-market or impairment numbers?**

For reconciliation and period-end needs, the `tres-report-advisor` skill (from the TRES Finance plugin for Claude Code) lists three reports. Unrealized gains, mark-to-market and impairment are in Revaluation, and its API type, the identifier for generating it programmatically, is spelled `REEVALUATION` with a double E. Asset Roll Forward (`ASSET_ROLL_FORWARD`) provides an asset quantity roll forward with a safety check. Ledger Reconciliation (`RECONCILIATION_LEDGER`) is the full reconciliation of on-chain data against the books, and it works in 5 layers. So the impairment question goes to Revaluation, and the on-chain vs. book question goes to Ledger Reconciliation.